Claude's centralized management, in beta since November 5, 2026, provides a company's parent organization with an admin console of its own, located at admin.claude.com. In Anthropic's terms, the parent organization is what represents a company across its Claude Enterprise organizations and its Claude Platform organizations, and with this feature that company-level entity has a dedicated place to be administered.